**Plan mode (Claude Agent SDK, Python)**

Plan mode makes a Claude Agent SDK agent come up with a plan for the user to approve before it takes any action. The Claude Cookbook's chief of staff example enables it by passing `permission_mode="plan"` to `send_query()`, the example's own wrapper around its agent loop. In the published example that argument is commented out, and uncommenting it turns plan mode on:

```python
from chief_of_staff_agent.agent import send_query

result, messages = await send_query(
    "/budget-impact hiring 3 senior engineers. Save your insights by updating the 'hiring_decision.md' file in /output_reports or creating a new file there",
    permission_mode="plan",
    output_style="executive",
)
```